**Q: I came across something called Inkbox while browsing Claude plugins. What is it?**

Inkbox is a plugin listed in the Claude marketplace, at claude.com/marketplace/plugins/inkbox. Its tagline is "Email, SMS, iMessage, and WhatsApp for AI agents." According to the listing, Inkbox gives an AI assistant its own communication identity, so the assistant sends and receives messages through its own address and number. The marketplace page has an "Add to Claude" button for adding it. Of the four channels in the tagline, WhatsApp has a condition attached: the assistant can read and answer WhatsApp messages when WhatsApp is enabled for your Inkbox identity.